IAM permissions for Safety Cases are what a caller must hold to use the beta Safety Cases API on Claude Models on Google Cloud (Anthropic managed), after the Compliance API is turned on. The role `roles/claude.admin` contains them, so a caller with that role has them. These permissions span every workspace, which is why only a limited set of callers should receive them.